Members of a sailing club's crew-finder site keep forgetting their passwords, and the volunteer who maintains it would like them to use their Claude accounts instead. He needs to know the scale of the job before proposing it to the committee.

Signing in with Claude fits, and supporting it takes six steps:

1. Choose a client type, confidential or public.
2. Create the OAuth app in the Claude Console.
3. Set up client authentication, which only confidential clients (apps with a back end) do.
4. Write the sign-in code.
5. Test it. A new app admits only its test users.
6. Publish it for review so that any Claude user can sign in.

His proposal should carry a caveat. The feature is a Beta Service: endpoints, parameters, and behavior can change during the beta, and it might not be suitable for production use.